A browser may be signed in to a claude.ai account that doesn't belong to the Claude organization a Slack workspace is connected to. This matters when linking an account for Claude Tag (Claude in Slack), because **Connect Claude account** opens claude.ai already aimed at the workspace's organization. That mismatch is the most common reason the link lands on a page saying "You don't have access to this organization or it doesn't meet the requirements for Claude for Slack." The page's title is **Can't access this organization**.